Getting an ID for a local JSON file on the Claude API takes an open file handle and one upload call in the Anthropic Go SDK. A file returned by `os.Open()` that is passed unwrapped is named after the final segment of its path, whatever follows the last `/`. To send a different name along with a content type, wrap it in `anthropic.File()` and pass the result to `client.Files.Upload()`:

```go
f, err := os.Open("/srv/exports/orders.json")
if err != nil {
	panic(err)
}
defer f.Close()

meta, err := client.Files.Upload(context.TODO(), anthropic.FileUploadParams{
	File: anthropic.File(f, "march-orders.json", "application/json"),
})
if err != nil {
	panic(err)
}
fmt.Println(meta.ID)
```